**`e.status_code` and `e.message` in the Python `except` chain**

`e.status_code` and `e.message` are exposed by `anthropic.APIStatusError`, the third clause in the Anthropic Python SDK's pattern for Claude API calls. That clause receives any non-2xx HTTP response not already taken by `NotFoundError` (404) or `RateLimitError` (429, back off and retry; a spend-cap 429 is not retryable). `APIConnectionError` follows for network failures before a response.

```python
try:
    msg = client.messages.create(...)
except anthropic.NotFoundError as e:
    ...
except anthropic.RateLimitError as e:
    ...
except anthropic.APIStatusError as e:
    print(e.status_code, e.message)
except anthropic.APIConnectionError as e:
    ...
```